**Q: How do I narrow Claude plugin analytics to, say, two products and one group at the same time?**

Repeat the `filter[]` parameter. On the beta `GET /v1/organizations/analytics/plugins` endpoint, each filter is a `dimension:value` string. Values within the same dimension are combined with OR, and different dimensions are combined with AND.

```
GET /v1/organizations/analytics/plugins?date=2026-03-02&filter[]=product:claude_code&filter[]=product:cowork&filter[]=rbac_group_id:{id}
```

That request means Claude Code or Cowork activity, and only for users in the given RBAC (role-based access control) group. The four supported dimensions are `plugin_name`, `product`, `rbac_group_id` and `user_id`. Any other dimension returns a 400 error, and a request can carry at most 100 `filter[]` entries.